A data analyst at a regional furniture retailer keeps getting questions from colleagues like "which stores sold the most sofas last quarter?" and she would like a model to turn such questions into database queries. Anthropic's claude-cookbooks GitHub repository has a guide for this job: Text-to-SQL with Claude, found in `capabilities/text_to_sql`. It teaches how to generate complex SQL queries from natural language, using prompting techniques, self-improvement and RAG (retrieval-augmented generation).

The folder has three parts. `guide.ipynb` is the main tutorial notebook, so she starts there. `data/` holds data files for the examples and for testing. `evaluation/` holds evaluation scripts that use Promptfoo, and the instructions for running them are in `evaluation/README.md`.